**Worked Example: One Criterion Through the Prior Authorization Review Skill**

The Intake & Assessment subskill of the Prior Authorization Review skill (anthropics/healthcare repository) includes a sample evaluation of one coverage policy criterion, "Imaging findings suggest need for tissue diagnosis". Its evidence is a "1.2cm RUL nodule on CT", "Growth from 8mm to 12mm over 6 months" and "PET-CT SUV max 4.2 (metabolically active)". The status is MET with confidence 95.

In `waypoints/assessment.json`, a result like this becomes one entry in `criteria_evaluation`, which holds the criterion, its status, evidence, notes and a confidence from 0 to 100. The other possible statuses are NOT_MET and INSUFFICIENT. The file's `policy` block records where the criterion came from: policy ID, title, type (LCD or NCD), contractor and covered indications.

Suppose the request lists a primary diagnosis and a comorbidity. At the Code Alignment Check, Claude is told to show which ICD-10 codes match covered indications, mark which are secondary or comorbidity codes, and confirm that the primary diagnosis is covered.

Suppose instead that one submitted code had failed validation. The skill requires that failure status to be stored, since Step 5 (Medical Necessity Assessment) checks code validity under the decision rules in rubric.md.

The case is not finished until the quality checklist is satisfied. It calls for a generated request ID, verified provider credentials, ICD-10 codes validated with details, CPT/HCPCS codes validated via the CMS Fee Schedule, a policy identified or documented as not found, every criterion evaluated, a recommendation, a valid JSON assessment file, and an audit justification with all citations and evidence.